**Q: I'm building a coding assistant on Claude's Messages API. What's there for running commands and changing files?**

Three Messages API tools fit. The bash tool lets Claude request shell commands, and those commands run in a bash session that keeps its state from one command to the next. The code execution tool lets Claude run Python and Bash code in a sandboxed container. The text editor tool is an Anthropic-defined tool with which Claude can view, create and edit text files.

Map them to your needs: a stateful shell session points to the bash tool, sandboxed Python or Bash points to code execution, and working on text files points to the text editor tool.